A measured search looks for Claude API latency changes by testing them, and it needs both an eval (a test of answer quality) and a budget. The search is cut to fit the money, so a small budget yields only directions with rough sizes, and the report should say so. A budget without an eval is spent differently: on timing the changes most likely to matter and on the cheapest quality check available, with every result labeled "quality not checked".